A developer at a travel agency has three backend services that all have to be called when a traveler moves a booking to another date. He wonders whether the agent should get three separate functions, one for each service, or a single one that covers the whole change.

The tool spec template in Anthropic's single-agent-loop-kit, at `skill/templates/tool_spec.md`, answers in one line: "One tool per thing the user wants done, not one per API." The traveler wants one thing, a moved booking, so the developer specifies one tool. The three services do not disappear from the plan. They go into the template's field for wrapped APIs, listed in the order that the tool calls them:

```
**APIs it wraps** (in call order):
```

The boundary of the tool follows the traveler's goal, and several APIs can sit inside it.